**Restoring access to a server that's running your task**

A dropped connection or a missing sign-in can cut Claude Code off from an MCP task, the job a Model Context Protocol server runs for a long tool call. Both problems are fixed in `/mcp`. Sign in there when the task displays `needs a sign-in to <server>` or `server '<name>' asked for a sign-in, and none was accepted within 300s`. Reconnect there when `reconnecting…` doesn't clear, or when the task reads `server '<name>' did not reconnect within 300s`.